**Answering tool permission requests automatically in Claude Code**

A developer who wants their own logic to approve or deny Claude Code's tool permission requests automatically has a hook for that purpose. Its name is `PermissionRequest`, and it arrived on November 18, 2025 in Claude Code 2.0.45. Microsoft Foundry support shipped in that same version, so both features date from one release. Running `claude --version` shows which Claude Code version is installed.